**Writing input validation for a C# wrapper. Does the smallest allowed task budget differ between Claude Haiku 5.5 and Claude Opus 5.6?**

It doesn't, so one check covers both. Task budgets (beta on the Messages API, header `task-budgets-2026-03-13`) give Claude an advisory token allowance for an agentic loop, and the lowest `task_budget.total` the Claude API accepts is 20,000 tokens on every supported model. A total of 20,000 passes, while anything smaller comes back as a 400 error.

In the C# SDK, the field to validate is `TaskBudget.Total`, and the Go SDK uses that same name. The Java and PHP SDKs call it `taskBudget.total`.